Farid is the controller at a make-to-order plant. He has seen jobs bid because they looked healthy at standard cost, only to lose money on the floor. He asks what evidence stands behind a recommendation to bid.

The customer-inquiry-intake skill in the Claude for Manufacturing plugin scores its bid/no-bid recommendation against three things: capability, its check of the plant's constraints, and actual cost on comparable closed work orders. It uses actual cost rather than standard cost because actual cost is the number that says whether the last job of this kind made money.

Each comparable is cited as of the date its work order closed, along with how old it is. A comparable from two years ago was priced in a different material market, and an estimator weighing it needs to know that without going to look.